An event-listing site extracts details from venue flyers using citations in the Claude API, which link each value to a supporting passage. The prompt requests one "field: value" line per field. The parser cuts `doors_open: 19:30` into three pieces and stores a stray closing remark as a field.

Once the response's `text` blocks are joined into lines, four rules fix this. Ignore any line without a colon. Split at the first colon only. Strip spaces from the name and the value. Discard lines whose name is not a requested field, which removes closing notes. In Python, with `lines` holding each line's text and citations:

```python
fields = {"venue", "doors_open"}
record = {}
for line in lines:
    if ":" not in line["text"]:
        continue
    name, value = line["text"].split(":", 1)
    name, value = name.strip(), value.strip()
    if name in fields:
        record[name] = {"value": value, "citations": line["citations"]}
```